`idle` is the name of the paused state for a dynamic workflow run in Claude Managed Agents (beta), and `workflow_run.status_idle` is the event that reports it. The payload identifies the run through `workflow_run_id` and gives no reason for the pause. Reaching the session budget, the session's spend cap, is one example of a cause. From this event alone, a client cannot tell whether the budget or something else paused the run. A pause that follows an interrupt might not send the event at all.